**Decision guide: choosing a custom role structure on Claude Enterprise plans**

Custom roles on Claude Enterprise plans grant capabilities to members through groups. Four patterns are common. Decide which features each team should have before creating any role, then pick the pattern that fits.

**Everyone shares a common set, and some people need extras.** Use base plus additive roles, the recommended approach for most organizations. Put common features such as web search, memory, and projects in a "Standard Access" role, and assign it to everyone through an "All Users" group. Create single-purpose roles such as "Cowork Enabled", which adds only Cowork, and place the members who need them in additional groups.

**Members fall into clear levels of access.** Use tier-based roles: "Full Access" with all features, "Standard Access" with most features, and "Restricted Access" with minimal features. Each member belongs to exactly one group, and that group is assigned to one tier.

**Needs follow the org chart.** Use department-based roles, and assign each department's group to the matching role. For example:

| Role | Capabilities |
|---|---|
| Engineering | chat, Cowork, Claude Code, code execution |
| Research | chat, web search, memory, projects |
| Business | chat, web search, projects only |

**Someone should handle part of administration without becoming an Owner.** Use admin delegation roles. Admin permissions and user capabilities are independent: a custom role can carry admin permissions with no user capabilities, or user capabilities with no admin permissions. A "Finance" role could grant Billing access and include neither chat nor Claude Code. An "Engineering Lead" role could mix the two kinds of grant by pairing Claude Code with Analytics view access.